# How to find when organization settings for Claude Code, Chat and Cowork were switched

The Claude Compliance API records several organization-level on/off changes as activities. To list them, call `GET /v1/compliance/activities` and filter by type.

**1. Pick the activity types.**

- Claude Code data sharing: `org_claude_code_data_sharing_enabled` when the organization enabled it, `org_claude_code_data_sharing_disabled` when it was disabled.
- Claude Code Desktop: `org_claude_code_desktop_enabled` and `org_claude_code_desktop_disabled`.
- The unified Chat and Cowork experience: `org_chat_cowork_unified_enabled` (object name `OrgChatCoworkUnifiedEnabled`) when the organization's setting was turned on. Turning it off is recorded as `org_chat_cowork_unified_disabled`.

**2. Pass them in `activity_types[]`.** This request asks for both directions of the Claude Code Desktop switch:

```
GET /v1/compliance/activities?activity_types[]=org_claude_code_desktop_enabled&activity_types[]=org_claude_code_desktop_disabled
```

The `activity_types[]` filter cannot be combined with `exclude_activity_types[]`.

**3. Read each record in `data`.** These activity types share a shape. Each has an `actor`, plus `current_value` and `previous_value`. The two value fields are optional and hold a boolean or null, so a record can arrive with either one missing or null. The activity type itself states the direction: a data sharing record ending in `_enabled` reports that sharing was enabled, and one ending in `_disabled` reports that it was disabled.

**4. Keep paging.** A page can hold fewer than `limit` activities while `has_more` is still `true`. Continue until `has_more` is `false` before deciding that the history is complete.